**Getting schema-shaped JSON back from the Claude API**

An application that needs Claude's answer as JSON with a fixed shape, such as an object holding only a `city` string, writes that shape as a JSON schema and includes it in the Messages API request. The schema sits in a `format` object of type `json_schema`, nested inside `output_config`. The Python dictionary below is such a value for `output_config`. This capability is named structured outputs.

```python
output_config = {
    "format": {
        "type": "json_schema",
        "schema": {
            "type": "object",
            "properties": {"city": {"type": "string"}},
            "required": ["city"],
            "additionalProperties": False,
        },
    }
}
```